**How to add GitHub repository files to a Claude Desktop project using a GitHub CLI sign-in**

These steps apply to Claude Desktop on third-party inference with the local GitHub connector, the GitHub server built into the app. They assume the admin's `managedMcpServers` entry has no `clientId`, which works in version 20.10192.0 or later. Adding files to a project needs 20.12914.0 or later, and isn't available if the admin set `projectCoordinatorEnabled` to `true`.

1. Sign in to GitHub CLI on the device. For GitHub Enterprise Server or a `ghe.com` tenant, add `--hostname` and the host's name.

   ```bash
   gh auth login
   ```

2. Connect the GitHub connector in Claude Desktop. At **Connect with your GitHub CLI sign-in?**, check the account that the prompt names and click **Connect**.
3. Add files from a repository to your project. Claude Desktop uses your connector sign-in to copy them into the project's folder on the device.
4. Use **Sync now** when you want newer versions.

**When copies are removed.** If you disconnect GitHub, your account can no longer open the repository, or the admin blocks `get_file_contents`, the copies go the next time you open the project's page or Claude works there. Edited copies remain. All copies remain while your sign-in is expired or revoked, GitHub can't be reached, or the GitHub IP allow list refuses your device, even after you've lost repository access. Deleting the project deletes them.

**Signing out.** Running `gh auth logout` doesn't cut off a running connector; click **Disconnect** or quit Claude Desktop.

**If the feature is turned off.** An admin may have set `get_file_contents` to `"blocked"` in the entry's `toolPolicy`, which disables it and also stops Claude from reading repository files.